A product engineer has rewritten his AI agent's instructions a dozen times, and the answers are still unreliable. His agent receives a large, unsorted pile of documents with every request. Anthropic's April 8, 2026 article on Carta Healthcare points to the likely weak spot: context engineering, which it describes as getting right what to include, what to exclude and in what sequence. An AI agent's performance isn't determined solely by the model, the article says; what the model is given to work with determines it too. Even the best prompt underperforms when fed incomplete, unordered or poorly scoped information. Lighthouse, Carta Healthcare's Claude-based platform for extracting registry data from patient records, illustrates the point. Every data point that it extracts needs different source documents, a different time window and a different amount of context to be answered correctly.